Gradient Labs builds customer operations agents for financial services. Anthropic's guide "Building Effective AI Agents" reported that the company deployed a customer support agent with Claude that understands customer queries within context and executes standard operating procedures. Its agents achieved 80-90% resolution rates and could handle complex workloads with limited human intervention, which the guide said enabled employees to focus on relationship building and other strategic work.